**`wag` credentials and validation**

A `wag` credential, the vault credential for workload authorization grants (beta) in self-hosted Claude Managed Agents, can't be tested by the validation endpoint for OAuth credentials. That endpoint answers with a `400` error when it is given one. Grants are checked by running sessions instead, starting with a session that has only the grant's vault, asks for an MCP tool, and gets an `agent.mcp_tool_result` event containing the tool's answer.